An interactive table inside Claude, listing relevant studies with their title, authors, year, citation count, abstract and a link to the original paper, is what a user gets after searching for research on a subject. The search can begin from either a topic or a research question, and it uses question-aware semantic search to find the studies. This search comes from SciSpace, a plugin in the Claude marketplace.